**Q: Why does my standalone request-timing script seem useless for message threads on the Claude API?**

A message thread lets each call after a conversation's first send only its new messages, and every such call, a continue, needs the ID of the last response. A script that fires isolated requests has no such chain to follow.

Time whole conversations instead, either on your eval or through the application's own timing, with prompt caching on in both the threaded and the unthreaded version. Before collecting any numbers, look at the bytes of a conversation's second request and confirm that the API accepted `thread`. Otherwise you could be timing two versions that both upload the full history.